A field seller who visits a dozen small shops in an afternoon often forgets details by the time she sits down to type them into her customer records. She wonders whether any company is working on letting her simply talk between stops. Cox Communications is, according to Anthropic's case study of June 29, 2026. Cox's sales agent, SAMI, runs on Claude through Amazon Bedrock, and new capabilities that were in development at that date let a seller dictate notes between visits, after which the system enriches the opportunity and updates Salesforce. SAMI belongs to a family of Cox agents named "ami," French for friend. The suite reaches beyond the seller and further down the funnel: it also helps order-fulfillment specialists organize and execute their work.